The openshell-policy design in anthropics/claude-quickstarts, which sandboxes Claude Managed Agents tools in NVIDIA OpenShell, leaves one question outside its scope. It does not try to decide what an agent should be allowed to do in the first place. That answer is the ceiling, the file stating the most network access a kind of agent's sessions may ever hold, and the design keeps it a human decision.